**Choosing a model for output that outgrows one request**

A developer who needs more output or more time in a turn than one request allows should pick Claude Opus 4.8, or a Claude 5 or later model, when calling the Claude API. Anyone deploying through a cloud platform should confirm the model list for that platform, which might be shorter. These are the models that support Resumable Messages, a beta feature turned on with the `resumption-2026-10-08` header.